A scheduler sees a suggested job swap in the morning report, beside a likely cause for last night's machine failure. He needs to know whether either has already been settled without him.

Neither has. The `daily-production-report` skill in Claude for Manufacturing treats both outputs as drafts requiring a human, not as actions. The reschedule proposal is drafted for the scheduler to accept or reject, and it is never applied. A breakdown diagnosis carried in from the plugin's `breakdown-diagnosis` skill stays labelled as advisory unless its contract, the rules governing that record, says a technician confirmed it.

The wording of the page follows the same line. In the list of today's actions, the skill tells Claude never to present a reschedule, a reserved capacity or a root cause as already approved.